**Q: My Python script calls Claude and I'd like it to print the HTTP status for errors I didn't plan for, while still treating rate limits and wrong model names separately. What's the pattern?**

Wrap `client.messages.create(...)` in `try` and chain four clauses from the Anthropic Python SDK:

```python
try:
    msg = client.messages.create(...)
except anthropic.NotFoundError as e:
    ...  # 404, such as a bad model ID
except anthropic.RateLimitError as e:
    ...  # 429: back off and retry
except anthropic.APIStatusError as e:
    print(e.status_code, e.message)
except anthropic.APIConnectionError as e:
    ...  # network failure
```

The third clause does what you want: `APIStatusError` receives any other non-2xx HTTP response and exposes `e.status_code` and `e.message`. The last clause covers a network failure that occurs before the Claude API has sent a response. A 429 caused by a monthly spend cap is not retryable, so backing off will not resolve that case.